Appending one more definition to `tools` looks like the obvious way to give a running Claude agent a new capability. On a model that runs the prefix check, which can answer mid-conversation `tools` edits with a 400 error, that approach is the one to avoid. Leave the parameter as it was and supply the new tool in a message, where the platform allows it. The Claude API feature that does this is in beta under the name add, remove, or turn off tools.